**Connecting to hosted Coinbase MCP**

To work with market data, portfolios, orders and other supported workflows through hosted Coinbase MCP (Model Context Protocol), the Coinbase plugin in the Claude marketplace makes the connection with native OAuth and verifies access. The tools it uses for those workflows are the ones that the selected client exposes. Of the plugin's two skills, the one responsible for connecting, verifying and using these tools is `coinbase-mcp`.